A weather-alert service used to read a month of Claude usage by assuming that entry zero was the earliest day and that each day had an entry. Since switching endpoints, its chart is out of order, has holes, and stops after 20 items.

The legacy Usage and Cost API filled `data` with time buckets, oldest first, empty ones included, each wrapping a `results` list. The beta Usage and Cost Analytics API (`/v1/organizations/analytics/usage` and `/cost`) fills `data` with flat rows instead, ranked by `order_by`. A row states its own `starting_at` and `ending_at`, keeps dimensions under `group`, and keeps metrics under `usage` or `cost`. A combination with no usage or cost gets no row, which explains the holes.

The cutoff comes from `limit`, which now counts rows per page rather than time buckets. It defaults to 20 and accepts 1 to 1,000, so the service must page through the rest.